Hosts that run MCP servers can auto-approve read calls and put a confirm dialog in front of destructive ones, and annotations on each tool are what their permission UI draws on. For that reason `local-security.md`, the hardening reference of Anthropic's `build-mcpb` skill, asks developers of local servers to annotate their tools. Delete and overwrite tools should carry `destructiveHint: true`, while each tool that only reads should be marked with `readOnlyHint: true`.